**Q: I'm new to Claude Code. What are my options if I want it to run a different Claude model?**

Claude Code gives you three ways, and they differ in how long the choice lasts. The `/model` command, typed inside a running session, switches models instantly. The `--model` flag, added when you launch Claude Code from a terminal, picks a model for that one session only. The `ANTHROPIC_MODEL` environment variable, exported in your shell config file, makes a model the permanent default for future terminal sessions.

```
/model
claude --model claude-opus-5-5
export ANTHROPIC_MODEL="claude-opus-5-5"
```

Reach for the slash command when you want a quick swap, the flag when you want a one-off session, and the variable when you always prefer the same model.